**What your browser can send back to Claude**

Page text or an acknowledgment goes back in a `text` block, a screenshot goes in an `image` block, and tab information goes in a `browser_state` block. The list ends there: if a result for a call such as `read_page` or `screenshot` contains a fourth kind of content block, the Claude API rejects the request with `invalid_request_error`. This limit applies to results for all member tools of the browser use tool, `browser_toolset_20260801`.